**I've been reviewing IAM for years, and one role holding both write and hard-delete makes me twitchy. How does EFS fence off transcript removal?**

It uses two layers. In an Enterprise Frontier Safeguards (EFS) customer-held S3 bucket, removal across `transcripts/*` is tied to a dedicated source identity, the label on an assumed-role session: `anthropic-efs-transcripts-removal`. That identity is granted `s3:ListBucketVersions` for the prefix `transcripts/*` and `s3:DeleteObjectVersion` on the objects there. The second layer is in the trust policy, where the Deny statement `OnlyNamedRolesMayRemove` blocks `sts:AssumeRole` with that identity for every principal but one: `arn:aws:iam::804820989669:role/anthropic-storage-broker-transcripts`. Another role that matches `anthropic-storage-broker-*` therefore can't start a removal session on the transcripts role.